**One auth setup should work everywhere Claude runs, right? I want to try Resumable Messages on Amazon Bedrock with my CLI login.**

Credentials depend on the platform. On the Claude API, you can sign in interactively with the CLI, and requests can take their access token from that sign-in; other credentials exist there too. A cloud platform such as Amazon Bedrock needs that platform's own credentials. Cloud platforms also have their own rules for Resumable Messages, some of which prevent a lost resumption token or a higher cost, so learn them before you send requests, even if the SDK resumes for you. The feature is in beta. On Amazon Bedrock it isn't available in AWS GovCloud, and on `bedrock-runtime` it works through InvokeModel only, not Converse.